`{}` is what a tool call's input looks like in two failure cases when `MessageAccumulator` builds a Claude message from a stream in the Anthropic Java SDK: the input was cut off, or it was not valid JSON. An empty object therefore cannot be trusted on sight. Both `stopReason()` and the input itself should be inspected before the application executes the tool.